A tool call written in text is one that Claude puts into its text output. Claude Opus 5 can produce one on the Claude API when thinking is off. Such a call has two consequences: it never runs, and it remains in the conversation history for the turns that follow. Adaptive thinking (`thinking: {"type": "adaptive"}`) at a lower effort level is the recommended way to address the problem.